# How to push `CLAUDE_STREAM_IDLE_TIMEOUT_MS` to developers from a Claude apps gateway

A Claude apps gateway can deliver Claude Code settings through policies, which are entries under `managed.policies` in its `gateway.yaml` file. Use one to raise `CLAUDE_STREAM_IDLE_TIMEOUT_MS` when Claude Code turns fail after long thinking because the stream is ended while it carries only pings.

**1. Check whether a policy already delivers settings.** If none does, stop and find out how Claude Code combines managed sources. By default, the first gateway policy that delivers settings turns off most of the settings that come from MDM and from `managed-settings.json`.

**2. Find the policies to edit.** List every policy that already delivers Claude Code settings to the developers you want to cover. Each of them needs the entry.

**3. Add an `env` entry under the existing key.** A policy holds its settings under `code`, `cli`, or `settings`. Place `env` beneath whichever of those keys the policy already has. For a `match: {}` policy keyed `cli`, the result looks like this, with the value written as a quoted string:

```yaml
managed:
  policies:
    - match: {}
      cli:
        env:
          CLAUDE_STREAM_IDLE_TIMEOUT_MS: "1800000"
```

**4. Restart the gateway.** It reads `gateway.yaml` at boot, so the edit takes effect only after a restart.

**5. Ask developers to restart Claude Code.** Do this after the gateway restart. Developers receive `CLAUDE_STREAM_IDLE_TIMEOUT_MS` when Claude Code starts again.